Priya builds a tenant-helpdesk bot for a property manager. Her prompt has blanks for a lease excerpt and a tenant's question, and she has no real messages to try in it yet.

The Claude Cookbook notebook "Generate synthetic test data for your prompt template" has Claude make up such inputs. It is written in Python with the `anthropic` SDK and uses `claude-sonnet-5-5`. The notebook defines its own helper, `get_test_data`, which is called with three arguments in this order:

1. The prompt template, with variables marked in double braces such as `{{QUESTION}}`.
2. The list of example variable values.
3. The planning text, which is Claude's written plan for what realistic values look like.

On a first run the list can be empty and the plan `None`:

```python
planning_text = None
USER_EXAMPLES = []
result = get_test_data(prompt_template, USER_EXAMPLES, planning_text)
```

Priya then reads the plan and the generated values out of `result`.